# Decision Guide: What to Build With the Zoom Meeting SDK for Windows

The Zoom Meeting SDK for Windows lets a native C++ desktop application host Zoom meetings. Headless bots, custom UI architecture with raw video and audio data, and deep integration with meeting features are all supported. The questions below draw on the zoom-meeting-sdk-windows skill in the partner-built Zoom plugin of Anthropic's knowledge-work-plugins repository.

**Does the program need an interface?** If it does, the skill lists native Windows desktop applications with full UI control as a design target. If it does not, the matching use is a headless bot, which joins meetings with no UI.

**Does it handle media directly?** Raw media access covers both directions, so a program can capture audio and video streams or send them.

**Does it keep a recording?** The skill says the SDK is designed to record meetings locally or to the cloud.

**Will the interface be a custom UI?** Three points then apply, each with its own page in the skill:

- Developers choose between an SDK-rendered approach and a self-rendered one based on raw data. The comparison is in `concepts/custom-ui-vs-raw-data.md`.
- SDK rendering involves child HWNDs (Windows window handles) and D3D (Direct3D), which `concepts/custom-ui-architecture.md` explains.
- There are 13 required virtual interface methods, listed in `references/interface-methods.md`.

For complete working code, the skill points to its custom UI video rendering example in `examples/custom-ui-video-rendering.md`.